Faster startup in Claude Code came partly from loading less at launch. Two components, the Artifact tool and the rules of the auto-mode classifier, were deferred until they are first used, and the interactive UI was dropped from what `claude -p` and Claude Code Remote load. Latency on the first request was improved separately, by reusing the API connection that had been preconnected. All of these changes shipped in Claude Code 2.1.283.